**My history list has two exchanges. After I compact the first, how do I stitch the list back together in Python and confirm nothing was lost?**

Reuse the conversation's model, `system`, betas and `thinking` on the compaction call, check its stop reason, then place the summary first:

```python
common = dict(
    model="claude-fable-5-1",
    system=SYSTEM,
    betas=["compact-2026-09-04", "thinking-binding-controls-2026-08-01"],
    thinking={
        "type": "adaptive",
        "block_binding": {"prefix_mismatch_behavior": "error"},
    },
)
summary = client.beta.messages.create(
    max_tokens=16000, messages=history[:2],
    compaction={"type": "summarize"}, **common,
)
if summary.stop_reason != "compaction":
    raise SystemExit(f"No summary: {summary.stop_reason}")

history = [
    {"role": "assistant", "content": summary.content},
    *history[2:],
    {"role": "user", "content": "What should we do next?"},
]
response = client.beta.messages.create(max_tokens=8192, messages=history, **common)
print(len(response.input_transformations or []))
```

Here `SYSTEM` is your system prompt. A printed zero means the thinking in the kept exchange held. Compaction on the Claude API is in beta.